# Briefing: what the Sentry triage quickstart's CLAUDE.md asks of Claude

The Sentry triage quickstart for Claude Managed Agents, in `managed-agents/sentry` of anthropics/claude-quickstarts, ships a CLAUDE.md file with instructions for Claude. They apply when a user asks to set the project up, get it working or debug it.

**Load references before acting.** The first move is to invoke the `/claude-api` skill. It loads the full Managed Agents API reference: agents, sessions, environments, events, webhooks, deployments, vaults and memory stores. Claude treats it as the source of truth instead of guessing field names. The second move is to read `./skill.md` and take the user through its checklist in order. Besides a debugging table, that file covers six gotchas: the vault always sending `Authorization: Bearer`, `allow_mcp_servers` versus `allowed_hosts`, archive-to-reauthorize, a deployment pinning an agent version, DST (daylight saving time) cron semantics, and auto-pause.

**Handle credentials carefully.** Before the second browser window opens, Claude explains that there are two OAuth grants. Claude Code's Sentry plugin credential serves the conversation, and the grant that `oauth_setup.py` saves to the vault serves unattended runs. Inspecting or copying Claude Code's credential storage is forbidden, as is placing a Sentry token in `.env`, a shell variable or the agent prompt.

**Bring two situations to the user.**

- Re-runs of `./agents/setup.sh` publish file edits as a new agent version and re-pin the deployment through `deploy.py`. When `ant apply` prints `refusing to apply`, the user sees the reason before Claude reaches for `--force`.
- The schedule is not left active without asking. For a disposable evaluation, `uv run python teardown.py` removes everything.